**Why is `fallback_credit_token` null on my Claude refusal?**

*I send the fallback credit beta, yet some refusals have no token. Shouldn't every refusal get one?*

Not every refusal qualifies. In the Claude API's fallback credit beta, `stop_details.fallback_credit_token` is the token that a retry on a fallback model redeems, and it has a value only if all six conditions hold:

1. The model supports fallback credit.
2. The request read tokens from the cache, or produced output that another model can continue.
3. Any extra conditions for the refusal's category are met.
4. The request isn't in a batch.
5. The refusal doesn't follow a tool call that failed to match your schema.
6. The request doesn't turn on `resumption`.

When one fails, the token and `fallback_has_prefill_claim` are both `null`.